**The `google-cloud-cli:slim` image in the Claude Code Agent Platform job**

`gcr.io/google.com/cloudsdktool/google-cloud-cli:slim` is the image used by the example GitLab CI/CD job (beta integration) that runs Claude Code on Google Cloud's Agent Platform. The job installs git with apt-get and installs Claude Code with the install script. That installer places `claude` in `~/.local/bin`, a directory missing from PATH in this image, so the job has to add it.

```yaml
image: gcr.io/google.com/cloudsdktool/google-cloud-cli:slim
before_script:
  - apt-get update && apt-get install -y git && apt-get clean
  - curl -fsSL https://claude.ai/install.sh | bash
  - export PATH="$HOME/.local/bin:$PATH"
```